**Our CTO asked what we'd actually get out of having engineering and security work with Claude. What does Anthropic say the result is?**

Anthropic's guide "The AI investment firm" states a three-part outcome for the back office, meaning its engineering, data, and security teams. Engineering teams build more. Junior engineers start from the house standard. The security team can inspect the controls around Claude. These are Anthropic's claims about the outcome, stated at the end of a chapter covering four use cases: running Claude Code under the firm's controls, building systems for agents as well as people, modernizing legacy systems, and working with Claude across the software lifecycle.